FDE App is a plugin listed in the Claude marketplace at claude.com/marketplace/plugins/ai-operations-consultant. The listing calls it "a Forward Deployed Engineer in your own Claude or Codex." According to that description, the plugin maps how a company really runs, ranks what slows the company down, and then plans, values and rolls out improvements.